Logs from a sales-analysis assistant show unfamiliar entries in each Claude API response, listing code that ran and its output. The developer, who enabled `code_execution`, wonders whether these entries are requests waiting on him.

They are `server_tool_use` blocks, which show what a server tool ran and what came back. In the common case execution is already complete when they arrive, so his application simply reads the final answer.

Two main exceptions exist. A paused loop returns `stop_reason: "pause_turn"`, and he re-sends the conversation with the paused response included. The other is a turn that also calls a client tool, one his own application runs. If both are in the same group of parallel calls, the `server_tool_use` block has no result yet, and the API runs it after he returns the client tool results.